The Claude Platform Compliance API begins logging at the moment it is enabled for an organization. Historical activities from before that point aren't available, as Anthropic noted in its March 30, 2026 announcement. An API key created or a file downloaded prior to enablement therefore cannot be fetched from the API's activity feed, which is its log of security-relevant events. Enablement is arranged by contacting the organization's Anthropic account team.